List Plugins, the Claude API endpoint at `GET /v1/organizations/plugins`, can be called with curl:

```bash
curl https://api.anthropic.com/v1/organizations/plugins \
    -H 'anthropic-version: 2026-10-21' \
    -H "Authorization: Bearer $ANTHROPIC_API_KEY"
```

The request sends an `anthropic-version` header and passes the key as a bearer token. The key must be an Admin API key with `read:plugins` or `read:org_audit`, or a Compliance Access Key with `read:compliance_org_data` while the Compliance API is enabled. Access is limited to Claude Enterprise organizations without HIPAA readiness enabled.